Getting from a webhook notification to the full record of a scheduled firing takes one lookup. In the Claude Managed Agents beta, `deployment_run.*` events (sent for scheduled runs, never for manual ones) include the run's ID at `data.deployment_run_id`. That value fills the path in `GET /v1/deployment_runs/{deployment_run_id}`, or serves as the argument to the Python SDK's retrieve method:

```python
client.beta.deployment_runs.retrieve(run_id)
```